**Worked example: a founder asks for Slack delivery**

Suppose a founder running Anthropic's launch-your-agent skill in Claude Code wants a Claude Managed Agents worker to send its results to Slack, and has no Slack credential yet.

The skill names the connector route openly. It also states the guardrail, which is drafts-only output plus an `always_ask` gate. Slack, like email, needs real setup (an app, OAuth or a webhook, and a vault), so the default plan is to mock it in v0, the first version, and wire it for real in v1.

For the mock, the skill uses either an outbox of schema-true payloads or a stubbed custom tool. Patterns and typical endpoint schemas for both are in `references/mock-connectors.md`. With that in place, v1 is just the swap to the real MCP server plus vault.

The deferral is written down straight away. Claude is told to add it to NEXT-DIRECTIONS.md under a numbered version, so that it reads as a planned release, with what, why deferred and how. Of the three available tags (not-possible, needs-credential and out-of-scope), needs-credential fits this case.

Had the founder wanted Slack wired immediately, the skill would have pulled the latest connector docs and then done it. The token or webhook would follow the "heads-up early, hand over late" approach, in which the founder learns where to fetch it while the skill stages everything that needs no key. At handover the skill looks in the shell environment first. Otherwise it pre-creates `my-agent/.env` with chmod 600 and gitignored, and the founder either pastes into that file or exports the key in their own terminal. Pasting into chat is the one thing ruled out, and a key that touches a transcript gets rotated.